**Restricting both the date and the weekday in a Claude Code schedule**

Setting a day of the month and a day of the week in the same Claude Code session schedule doesn't require both to be true. A date qualifies as soon as one of the two fields matches it. Weekdays are numbered, with Saturday as `6` and Sunday as either `0` or `7`. The either-field rule is standard vixie-cron semantics, and it governs the 5-field cron expressions that the `CronCreate` tool accepts.